**The Continue with Claude dialog box and the request behind it**

The **Continue with Claude** dialog box appears in more than one place when people add a connector, such as the Connectors Directory and chat suggestions. Whichever place displays it, the request that Claude then sends to the connector's authorization server is identical. A developer building sign-up from a connector, part of the signing in with Claude beta, therefore writes a single implementation that serves every one of those places.